**Fixing a saved repository list automatically after a rename**

A sync script for a Claude Tag Bundle can learn a renamed repository's new name from the error itself. When the Claude Tag API (beta, limited to Claude Enterprise organizations) rejects a repository update with `400` and `repository_renamed`, the response supplies a map from every former name to its current one. The script swaps those names into its own copy of the list and sends the update again. The map is in `error.details.current_names`.